# Worked example: filling in `shared` for an ELA lesson

A teacher uploads a reading lesson and asks the `k12-lesson-differentiation` skill, from Anthropic's anthropics/k12-teacher-skills repository, for tiered versions. The skill's ELA reference, `references/ela.md`, specifies what goes under `shared` in `differentiation.json`. With placeholders in brackets, and showing only some of the fields, the result looks like this:

```json
{
  "shared": {
    "subject": "ELA",
    "standard_code": "[CCSS-ELA code, verbatim]",
    "standard_text": "[CCSS-ELA standard text, verbatim]",
    "t1": {
      "teacher": "[the difficulty and what to watch for, as a plain sentence]",
      "student": "[the first task]"
    },
    "t2": {
      "teacher": "[the difficulty and what to watch for, as a plain sentence]",
      "student": "[the second task]"
    }
  }
}
```

The subject is the string `"ELA"`. The two standard fields carry the CCSS-ELA standard word for word.

Suppose the lesson has two core tasks, a central-idea organizer and a summary. Each gets its own key, `t1` and `t2`, because the mapping allows one task per key, running from `shared.t1` up to `tN`. These are the core reading and writing tasks that all tiers share. Each is faceted, meaning that it has two parts: `teacher` is a plain sentence naming the difficulty and what to watch for, and `student` is the task itself.

The standard and the tasks are handled in opposite ways. The standard is copied exactly, but the uploaded lesson's student-facing text must not be. The reference's copyright rule tells Claude not to reproduce that text verbatim and to rewrite it as original content, so each `student` value is newly worded.